`onboard.py` is the main orchestrator script of the m5-onboard skill in the cwc-makers plugin. It drives the sub-scripts in order and handles the handoffs between them: waiting for reboots, capturing the MAC and reporting progress. For a fresh or unknown M5Stack device, the default command runs detect, identify, flash and install apps end to end:

```
python3 scripts/onboard.py --apps buddy
```

The skill prefers calling `onboard.py` directly over stitching the sub-scripts together by hand, unless the user asks for a partial run.